Installation Settings is a resource in the organization plugins part of the Claude API. The installation settings of an organization-owned Plugin say which members the Plugin is for. The resource has three endpoints, which list, set and remove these settings, and all three sit under the same path:

```
/v1/organizations/plugins/{plugin_id}/installation_settings
```

Listing uses `GET` on that path directly. Setting uses `POST` and removing uses `DELETE`, and both add a `/{target}` segment to the end of the path.